When planning a browser agent on Claude Platform on AWS, pick from listed models such as Claude Fable 5.2, Claude Opus 5.6, Claude Sonnet 5.6, or Claude Haiku 5.5. Each of these supports the browser use tool (`browser_toolset_20260801`), through which Claude operates webpages in your own browser, on the Messages API. One family has no entry at all in that platform's list for this tool: Claude Mythos.